A pension fund's liability manager cares most about long-dated rates and wants to confirm that an automated swap curve reaches out to thirty years and reports rate sensitivity at each point.

It does in `/analyze-swap-curve`, a command of the partner-built LSEG Financial Analytics Plugin in the anthropics/financial-services GitHub repository. To build the swap curve, the command tells Claude to call `ir_swap`, the LSEG swap pricing tool, in price mode for six standard tenors (maturities): 2Y, 5Y, 7Y, 10Y, 20Y and 30Y. At each tenor Claude extracts the par swap rate and the DV01, the change in value for a one basis point move in rates. The swap rates are later compared with government yields and inflation breakevens, and the final trade recommendations come with DV01-neutral ratios.